Leaked API keys and stolen sign-ins become much harder to abuse when an organization accepts covered requests only from ranges it trusts. One kind of entry can weaken that protection, because an attacker might send traffic by the same route and so use the compromised key or sign-in. The entry in question is a shared proxy address, and it deserves consideration before being added to a Claude Platform or Claude Enterprise IP allowlist (beta).